**Keep Opus 4.8 or keep fast mode: do I have to choose?**

*Our chat backend calls `claude-opus-4-8` with `speed: "fast"`. What are my options?*

You do have to pick one. Fast mode, requested with `speed: "fast"`, was removed for Claude Opus 4.8 on November 30, 2026, and that combination of model and setting returns an error. The model itself remains available.

To stay on Claude Opus 4.8, delete `speed` from requests to `claude-opus-4-8`. To go on using fast mode, migrate to Claude Opus 5.5 and leave `speed: "fast"` in place.

Check your fallback setup too. If any fast mode request can fall back to Claude Opus 4.8, review that model's fallback entry. The "Fallback with fast mode" guidance says what to set for `speed` with server-side fallback and with the SDK middleware.